Getting single-cell ATAC-seq data into Python for PeakVI depends on where it was produced, according to the scvi-tools skill of Anthropic's Bio-Research plugin. An ArchR project is exported from R and its files are read in Python afterward:

```r
saveArchRProject(proj, outputDirectory="atac_export", load=FALSE)
```

From Signac, the peak matrix and metadata are exported. Output from 10x Genomics Cell Ranger ATAC needs no such export step, because scanpy (imported as `sc`) reads its peak-cell matrix, usually in filtered_peak_bc_matrix format, directly. The HDF5 file loads with `sc.read_10x_h5("filtered_peak_bc_matrix.h5")`, and the mtx directory loads with `sc.read_10x_mtx("filtered_peak_bc_matrix/")`.